**Q: How do I give one Claude Managed Agent the ability to farm out work to others? Python SDK.**

Set `multiagent`, a top-level field on `agents.create()` or `agents.update()`, with the type `multiagent_20261001`. It does not go in `tools[]`. Here `reviewer` is an agent created earlier:

```python
orchestrator = client.beta.agents.create(
    name="Engineering lead",
    model="claude-opus-5-6",
    system="Delegate code review to the reviewer.",
    multiagent={
        "type": "multiagent_20261001",
        "subagents": {"type": "enabled", "predefined_agents": [reviewer.id]},
        "workflows": {"type": "disabled"},
    },
)
```

That agent is now a coordinator. Its roster, the list of agents it can delegate to, is resolved from this config, so `sessions.create()` needs nothing for it. The feature is in beta, and the SDK sets the `managed-agents-2026-04-01` header automatically. Amazon Bedrock is an exception: there `multiagent` takes only the `coordinator` type.